In a grant-writing assistant, one Claude model drafts the application and consults another for a second opinion on structure. The developer upgrades only the drafting model, from Claude Fable 5.1 to `claude-fable-5-2`, leaves the consulted model at Claude Opus 5.5, and starts receiving 400 errors.

This setup uses the Claude API's advisor tool, where the drafting model is the executor and the consulted model is the advisor. The November 9, 2026 launch restricted the pairing. As executors, Claude Fable 5.2 and Claude Mythos 5.2 accepted only Claude Fable 5.2 or Claude Mythos 5.2 as the advisor, and any other advisor returned a 400 error. It was one of four breaking changes from Claude Fable 5.1.

The developer sets the advisor to `claude-fable-5-2`. The other accepted choice, `claude-mythos-5-2`, was available only to organizations verified through Anthropic's verification programs.